**Worked example: accounting for all 24 QuickStart tools**

The QuickStart accounting plugin for Claude lists 24 tools in its Claude marketplace entry, in alphabetical order. Sorting the names by subject and keeping a running count shows how the total is made up. The groups below are drawn from the tool names.

Step 1 collects the tools for records. There are ten: `create_record`, `read_record`, `update_record`, `delete_record`, `list_records`, `read_record_sublist`, `get_record_model`, `get_record_apply_candidates`, `execute_record_action` and `execute_record_transform`. The running total is 10.

Step 2 adds reporting. Five names contain the word "report": `report_catalog`, `describe_report`, `configure_report`, `report_filter_values` and `run_report`. That brings the count to 15.

Step 3 covers preferences, with `discover_preferences`, `read_preferences` and `set_preferences`. Three more tools make 18.

Step 4 gathers attachments and files. Two of these names also contain "record", namely `list_record_attachments` and `set_record_attachment`, and they are counted here alongside `upload_temporary_file`. The total reaches 21.

Step 5 picks up what remains: `notifications`, `todo_list` and `submit_contact_support_request`. With these three, the count arrives at 24.

The sum is 10 + 5 + 3 + 3 + 3 = 24. Record tools form the largest group in QuickStart and reporting tools the second largest, while preferences, attachments and files, and the remaining tools contribute three names each.